**Troubleshooting: old code breaks after upgrading the Anthropic Python SDK past 0.28.0 or 0.39.0**

These entries apply to projects written against 2024 releases of the Anthropic Python SDK.

**Symptom: `client.count_tokens()` or `client.get_tokenizer()` no longer exists.**
Version 0.39.0 (2024-11-04) removed both legacy methods as a breaking change. The replacement named at that time was `client.beta.messages.count_tokens()`, which supports newer models and all content functionality, such as images and PDFs. Message token counting had been added three days earlier, in version 0.38.0 (2024-11-01), so the new method of counting was in place before the old methods disappeared.

**Symptom: token counting is missing from the Vertex client.**
The Vertex client received token counting separately, in version 0.41.0 (2024-12-17). A Vertex project on 0.38.0, 0.39.0 or 0.40.0 predates that support and needs 0.41.0 or later.

**Symptom: streaming code that uses `event_handler` stops working.**
Message streaming and tool streaming were refactored to an event iterator structure in version 0.27.0 (2024-05-30). Version 0.28.0, released on the same day, removed the old `event_handler` API as a breaking change. Rewrite the handler so that it iterates over the stream's events. If the code streams beta messages, check the version too: the streaming helpers for beta messages were added in version 0.43.0 (2025-01-14).

**Symptom: the upgrade causes trouble on a Python 3.7 interpreter.**
Support for Python 3.7 was dropped in version 0.39.0 (2024-11-04), the same release that removed the legacy token methods. Releases from that version onward are not supported on Python 3.7, so the interpreter has to be upgraded along with the SDK.